**What use-case-triage outputs**

`use-case-triage`, a skill in Anthropic's `privacy-legal` plugin (repository anthropics/claude-for-legal), gives each data processing activity one of four classifications: PROCEED, PIA REQUIRED, DPIA MANDATORY or STOP. PIA stands for privacy impact assessment and DPIA for data protection impact assessment. The classification comes with the reasoning behind it, a conditions table if one is required, and cross-plugin handoffs.